Rolling back an upgrade of self-hosted Claude Managed Agents starts with a saving step when workload authorization grants (beta) are in use. An operator needs a caller with read access to all vaults, and `admin` is one example. With that caller, the operator keeps a copy of what the API records for each active vault credential of type `wag`. For the rest of the steps, consult the archive documentation of the release being abandoned.